**My paper's experiments ran on the original Claude Opus 4, and a reviewer wants a rerun. Is there any way to reach that model?**

Not through ordinary Claude API requests, but there was a route for researchers. Claude Opus 4 (`claude-opus-4-20250514`) and Claude Sonnet 4 (`claude-sonnet-4-20250514`) were both retired on June 15, 2026, and all Claude API requests to them began returning an error. Researchers could request ongoing access through the External Researcher Access Program, which is the option that fits your case. For work that doesn't need the exact original model, Anthropic recommended Claude Opus 4.8 in place of Claude Opus 4, and Claude Sonnet 4.6 in place of Claude Sonnet 4.